**I've run quality at two plants, and a list of old NCR numbers never told me much. Am I right that the `ncr-writeup` skill in Claude for Manufacturing also says whether the previous fix worked?**

Yes. For any match that the recurrence search finds among prior nonconformance reports (NCRs) and closed corrective and preventive actions (CAPAs), the `ncr-writeup` skill in Anthropic's Claude for Manufacturing plugin tells Claude to report whether the earlier corrective action held. The skill calls this "the highest-value line in the whole chain." The answer is recorded in the outcome value: `recurrence_prior_capa_held` means the fix worked and this is something new, while `recurrence_prior_capa_failed` means it happened before and the fix did not hold.